Each `github_repository` entry in a Claude Managed Agents (beta) session describes exactly one repo, and a session may hold several such entries. The rule is one `resources` item per repository. This Python SDK call mounts two:

```python
import os

session = client.beta.sessions.create(
    agent=agent.id,
    environment_id=env_id,
    resources=[
        {
            "type": "github_repository",
            "url": "https://github.com/owner/frontend",
            "authorization_token": os.environ["GITHUB_TOKEN"],
        },
        {
            "type": "github_repository",
            "url": "https://github.com/owner/backend",
            "authorization_token": os.environ["GITHUB_TOKEN"],
        },
    ],
)
```

Both repos are cloned into the session container before the agent starts running.